**Worked Example: Reading Funnel's Sample Questions Against Its Platforms and Tool Names**

Suppose a marketer is evaluating Funnel, a marketing analytics plugin for Claude, and takes its three sample questions one at a time.

**Question 1: "Compare my spend, CPA, ROAS, and revenue across all my marketing channels in the last 6 months".** CPA is cost per acquisition and ROAS is return on ad spend. The marketer checks which channels are covered. Funnel's listing names five ad platforms: Google Ads, Facebook Ads (Meta), TikTok Ads, LinkedIn Ads and Microsoft Advertising (Bing Ads). It also names Google Analytics, Shopify and HubSpot, and it cites 600+ other platforms.

**Question 2: "Which campaigns generated the most HubSpot pipeline?"** HubSpot is one of the eight platforms identified by name, so this question refers to a platform that the plugin explicitly covers.

**Question 3: "How am I pacing towards my budget and revenue target?"** This question names no platform. It sets progress against two targets, budget and revenue.

The marketer then scans the tool names. Three mention workspaces: `list_workspaces`, `load_workspace` and `get_workspace_context`. Six mention media plans: `measurement_create_media_plan`, `measurement_list_media_plans`, `measurement_get_media_plan`, `measurement_compare_media_plans`, `measurement_get_media_plan_run_status` and `measurement_get_media_plan_projected_results`.

None of the three sample questions mentions a workspace or a media plan, so the marketer learns of those two areas from the tool names. Funnel's listing gives the tools by name only and does not pair any sample question with a particular tool.